A Claude Code Review pilot estimates monthly spend from an organization's own pull requests before a wide rollout. First, set a monthly spend limit for the pilot. Next, turn on Code Review for a few representative repositories with **Review runs** set to **Once after PR creation** or **Manual (@claude review)**. After several reviews have run, open claude.ai/analytics/code-review, select the week or month when most of the pilot's reviews ran, and read each repository's **Avg $/run** value in the **Repository breakdown** table.